Citations, the Claude feature that returns the document passages supporting each claim in an answer, works with every active Claude model. Its status is stable on each platform that offers it: the Claude API, Amazon Bedrock, Amazon Bedrock (bedrock-runtime), Claude Platform on AWS, Claude Models on Google Cloud in both the Anthropic managed and Google managed forms, and Microsoft Foundry.